For a garden-center kiosk that answers plant-care questions with Claude, the developer has upgraded to the `anthropic` Python SDK 1.x. She wants existing `httpx` code to keep its names while actually using `httpx2`, the fork that the SDK now runs on, and she needs the exact order of the startup lines.

The process-wide alias takes three statements, placed as the very first lines of the application's entry point:

```python
import httpx2

httpx2.alias_httpx()

import httpx  # now the httpx2 module: httpx.Client is httpx2.Client
```

The order matters: `httpx2` is imported, the alias is installed, and only then is `httpx` imported. From that point the name `httpx` refers to the `httpx2` module, so `httpx.Client is httpx2.Client` holds. Calling the alias after `httpx` or `httpcore` has loaded raises `RuntimeError`. The pattern suits applications like the kiosk and is not for libraries.